**Grafana service account roles: `Viewer`, `Editor`, `Admin`**

`Viewer` can read dashboards and run datasource queries. `Editor` can create and edit dashboards, annotations and silences. `Admin` covers users, datasources and service accounts. These org roles are not the last word on access, because folder-level permissions can grant more or less than the org role on specific folders. The breakdown comes from the Grafana endpoint reference in the grafana-api skill (`grafana` plugin, `anthropics/claude-tag-plugins`).